A build engineer, Yusuf, is reading the error output of an automated job that calls `claude -p`. One line begins with the name of his team's mod and continues with `hooks module not loaded`. He can't tell whether it's noise.

It's a real report: Claude Code refused the mod's hooks module in that run. The message arrives on stderr because `claude -p` is a non-interactive run, which has no transcript to show it in.

The useful part is the text following `not loaded:`, which gives the refusal reason. For instance, `installed plugins that are not managed load no hooks module in this mode (--bare)` means Claude Code was started with `--bare`, and `another plugin of that name loads first` means another enabled plugin shares the mod's name and holds it. Yusuf reads the reason on his own line and traces it to its cause.